**Q: Before I propose message threads as a speedup for our Claude API agent, is there any chance we have them already? Nobody on the team remembers turning them on.**

There is a chance. A message thread lets each call after a conversation's first send only its new messages, and it is requested through the `thread` field. Your team doesn't have to have written that field, since some SDK helpers and tool runners can add `thread` on their own. If your agent is built on one of those, the application code may never mention it.

Reading the code therefore can't settle the question. Look at a request as it is actually sent and check whether it carries `thread`. If it does, the feature is already in use and there is nothing new to propose.